**Deny, Deliver and Always deliver**

Deny, Deliver and Always deliver are three buttons in Claude Code for VS Code that act on held messages from other sessions. Claude Code 2.1.333 added them on November 30, 2026. That release also gave Claude Code a notice that appears when a held message from another session expires unanswered.